**Q: My library targets .NET Standard 2.0. I assumed Anthropic's C# SDK doesn't support that target, so I was about to write my own HTTP wrapper for the Claude API. Do I need to?**

No. Version 10.4.0 of the Anthropic C# SDK, released on 2025-11-25, added support for .NET Standard 2.0. It was the only feature listed for that release. If your assumption came from trying 10.3.0 or something earlier, those releases predate the addition. Reference 10.4.0 or later of the `Anthropic` package. When choosing a version, keep in mind that the next release, 11.0.0 on 2025-12-01, listed a breaking change in which client properties switched to readonly types.